**Where Anthropic documents invoice-chasing failures for small businesses**

Chasing overdue invoices across QuickBooks, PayPal, Stripe and Airwallex can fail in recognizable ways, such as the same invoice appearing in two systems, rate limit errors, or voided invoices that still look unpaid. Anthropic collects these known failure modes in a reference file named gotchas.md. That file belongs to invoice-chase, one of the skills in the small-business plugin, and it can be found in the anthropics/knowledge-work-plugins repository on GitHub.